An IT administrator, Farah, gets a ticket from a developer: "Please add whatever credentials this coding agent's automation needs to our repository." The ticket names none of them.

The project is a fork of Anthropic's riv2025-long-horizon-coding-agent-demo, and its LEARNINGS.md lists three secrets that the GitHub Actions workflows require:

- `AWS_ACCESS_KEY_ID`
- `AWS_SECRET_ACCESS_KEY`
- `AWS_AGENTCORE_ROLE_ARN`

Workflows read secrets through `${{ secrets.* }}`. They are separate from the repository variables, such as `AWS_REGION` and `AWS_ACCOUNT_ID`, which are read through `${{ vars.* }}` and which must also be set.

The repository is archived and receives no security patches. Its README advises reviewing the IAM policies, the agent's command allowlist and the test-verification gates against one's own threat model before deploying to any account that holds real workloads or data.